**Reading the `agents.x-k8s.io` version list after an early GKE upgrade**

The `agents.x-k8s.io` versions that a cluster serves determine how to repair self-hosted Claude Managed Agents when GKE reached 1.37.2-gke.1325000 before the Agent Sandbox move from `v1alpha1` to `v1beta1` was done:

```bash
kubectl api-versions | grep agents.x-k8s.io
```

Output with both versions calls for fixing the stored versions. Output with `v1beta1` alone is handled per environment. Reinstall the sandbox chart where the install still uses `v1alpha1`, and run step 6 of the move, which updates owner references, in the other environments.